While building a role for the data science team, a Claude Enterprise admin at an insurer hit two puzzles. One Claude model was listed but wouldn't turn on, and another wouldn't turn off.

Both are expected behavior under Model access, the part of a custom role's Models tab (Organization settings > Roles) where each model is turned on or off for that role. Models disabled at the organization level still appear in the list, but they can't be enabled for a role until they are turned on for the organization in Organization settings > Models. That explains the first puzzle: the model gets enabled there first, and then the admin returns to the role and turns it on. The second model was a Haiku model. Haiku models are always on and can't be disabled, so the role keeps access to them.